**Building a thin HTTP wrapper for Claude Managed Agents. Can one `send()` function cover user messages, tool output and approvals, or do those need three routes?**

One function is enough. All three go to `POST /v1/sessions/$SESSION_ID/events`, whose body is an object with an `events` array, and the `type` on each event says what you are sending. Use `user.message` for text from the user, `user.custom_tool_result` for the output of a custom tool that your code ran, and `user.tool_confirmation` to allow or deny a paused tool call. The other fields vary by type:

```json
{ "type": "user.message", "content": [{ "type": "text", "text": "Review the auth module for security issues" }] }
{ "type": "user.custom_tool_result", "custom_tool_use_id": "sevt_abc123", "content": [{ "type": "text", "text": "No linting errors found." }] }
{ "type": "user.tool_confirmation", "tool_use_id": "sevt_abc123", "result": "deny" }
```

Managed Agents is in beta, so have the wrapper send `anthropic-beta: managed-agents-2026-04-01`.